The owner of a job shop charges one margin on most work, a thinner one for a large aerospace customer and a higher one on prototypes. He wonders how to record that, and what happens if he mistypes a digit.

Step 10 of the `onboarding` setup skill in the Claude for Manufacturing plugin asks for margin as a default plus any customer or job type that differs, and writes it as JSON in this shape:

```
{"default":0.32,"by_customer":{"EXAMPLE-AEROSPACE":0.28},"by_job_type":{"prototype":0.45}}
```

The rate values are then shown back once, in their own section of the approval draft, the preview he reviews before anything is written, so that a typo can be caught. Only on his explicit yes are they written as **confirmed**, with the name of the person who gave them and the date, as in this example line:

```markdown
- **Labor rate:** confirmed 71.00/hr - given by Pat Doyle, 2026-10-02
```